**How do products render those little "found the failing test, checking the config next" lines while an agent works? I'm on Claude Fable 5.1 and hoped I wouldn't have to write them by hand.**

The model writes them for you. Between tool calls, Claude Fable 5.1 produces short notes on what it just found and what it will do next, and the Claude API returns them as progress-update `thinking` blocks. To receive their text, set `thinking.display` to `"updates"`. This option is in beta, so the request must carry the `thinking-display-updates-2026-08-18` header. In your client, check each `thinking` block in the response and show every non-empty one as a status line. Without that setting, the default display of `"omitted"` leaves those blocks empty.